**One tool configuration for an app that switches models**

An application that sends the same Messages API request to Claude Opus 5 on some days and Claude Opus 5.6 on others can't rely on forced tool use, because Claude Opus 5.6 rejects the `any` and `tool` types with a 400 error. It needs a value that all Claude models take. That value leaves room for thinking or an explanation ahead of the call, and it also allows a response with no tool call. It is the `auto` type of `tool_choice`:

```python
tool_choice={"type": "auto"}
```